When requests through an MCP tunnel in Claude Enterprise begin to fail, an expired credential is one possible cause. Any one of three expiries has this effect: that of the connect token, the server certificate, or the certificate authority (CA). The maintenance routine depends on where the certificates came from. A deployment that supplies its own certificates, and so doesn't have the tunnel stack's setup component create them, follows different upkeep and works without a setup token.